**Migration checklist question: our config sets `top_p` on every call. Surely that just carries over to Claude Sonnet 5, as on earlier Sonnets?**

It doesn't carry over. A Claude API request to Claude Sonnet 5 that sets `top_p` returns a 400 error, and so does one that sets `temperature` or `top_k`. The restriction is new for Sonnet-class models, which explains why your existing config never ran into it.

Add a step to the checklist that strips all three parameters from requests. Whatever tone or stylistic variety you were getting from them now belongs in the system prompt, as written instructions that describe the voice you want and the ways the output should vary.